`Requests sent from a sandbox with restricted network access are not allowed to use this endpoint.` is the opening of a Claude API error message sent to code in a `limited` Claude Managed Agents sandbox (beta, header `managed-agents-2026-04-01`). It appears with two statuses. With 403, it answers requests that create or update a vault or vault credential. With 400, it answers restricted calls of the 400 group apart from fallback credit redemption and `mcp_oauth` credential validation, which have their own messages.